**Q: Did all those tool beta headers go away on one day in February 2026? I'm writing a changelog entry for our Claude API client.**

They went on two dates, so your entry needs both.

- **February 5, 2026:** fine-grained tool streaming stopped requiring a beta header on any model or platform.
- **February 17, 2026:** the code execution tool, web fetch tool, memory tool, tool search tool, and tool use examples stopped requiring one. The web search tool and programmatic tool calling were listed that day as available with no beta header required.

The "any model or platform" wording was attached specifically to fine-grained tool streaming, so keep that phrase on the February 5 line of your changelog.